An MCP implementation that already serves skills with its own `skill://` URI layout has to change before it conforms to the Skills Extension, though the work is mechanical and not semantic. SEP-2640, the Model Context Protocol proposal created 2026-04-23, gave an example that handled discovery through a per-skill `_manifest` instead of a central index, mapped metadata differently and structured its URIs differently. That example was FastMCP's SkillsProvider, whose migration the Skills Over MCP Working Group listed as a near-term priority.